Vinoo Ganesh, CEO of Kepler, described the company's plans in Anthropic's April 30, 2026 article on how Kepler builds with Claude. "Kepler Finance is our first product," he said. "It won't be the last." Kepler Finance is a research platform for financial services on which analysts ask questions in plain English and receive verifiable answers. Ganesh founded Kepler in 2025 with John McRaven, the company's CTO.